**One of the Claude models we route to rejects `role: "system"` messages. How far can I go in adapting the history for it?**

Only as far as that one removal. When a single preserved-thinking conversation is routed across several Claude models, each model should receive the same `messages`. The lone exception is your case: leave out the `role: "system"` messages on requests to a model that rejects them.

Everything else travels unchanged, including thinking blocks that the receiving model may be unable to read. The API's model check drops such blocks itself, and changing the `model` field alone never fails the prefix check, which verifies that the earlier conversation is unchanged. Removing thinking blocks on the switch is what introduces a break.